Skills that you keep in a local folder are missing from a Claude Desktop SSH session until you move them over by hand. Desktop runs Claude Code on the remote machine without transferring that folder from your computer. The fix takes two steps: place a copy of the folder under `~/.claude/` on the remote machine, and afterwards begin a new session. The folder that needs this treatment is `~/.claude/skills/`.